**Organization Admin and Billing roles in Claude Console Workspaces**

The Organization Admin and Organization Billing roles carry automatic permissions across all Workspaces in a Claude Console organization. An Organization Admin is added as Workspace Admin to every Workspace. A Billing role holder is granted the ability to see cost, usage, and limit values for all Workspaces, and can be upgraded to the Organization Admin role. Members holding either organization role cannot be removed from Workspaces.